Asset Balances V2 (API type `RAW_BALANCES_V2`) is a TRES Finance report with three tabs: Asset Balances - PT, Cost Basis and raw_data. It holds the same underlying data as Asset Balances in a cleaner layout, which the TRES Finance report catalog ties to board/executive reporting, cost basis summaries by asset class and sharing with external parties. It does not support Time Capsule, the option for reconstructing past balances, so historical lookups require Asset Balances with Time Capsule or the commit-based Archives report.